**How do I put limits on a field in a PHP structured output class?**

*I'm using structured outputs with the Anthropic PHP SDK for the Claude API. My class has an age and an email. Where do I say "0 to 150" or "must be an email"?*

Use the `#[Constrained]` attribute, whose full name is `Anthropic\Lib\Attributes\Constrained`. It sits directly above the property and takes each constraint as a named argument:

```php
use Anthropic\Lib\Attributes\Constrained;
use Anthropic\Lib\Concerns\StructuredOutputModelTrait;
use Anthropic\Lib\Contracts\StructuredOutputModel;

class Profile implements StructuredOutputModel
{
    use StructuredOutputModelTrait;

    #[Constrained(description: 'Age in years', minimum: 0, maximum: 150)]
    public int $age;

    #[Constrained(format: 'email')]
    public string $email;
}
```

One attribute can carry several constraints, as the age property shows. They are enforced in different places: `description` and `format` travel to the API in the schema, while the SDK checks `minimum` and `maximum` against the response.